**Q: I found Claude in my list of Outlook apps, but there's no Remove option anywhere. Am I looking in the wrong place?**

If you have reached the right place for your client and still see no way to remove it, Claude for Outlook is managed by your administrator, so ask them to remove it. The right place is Manage your apps on the Apps page in Outlook on the web and Outlook on Windows, or the Add-Ins for Outlook dialog in Outlook on Mac and in classic Outlook when its button reads Get Add-ins. An absent remove option in those locations points to admin management.